A regional planner is mapping who runs pools, gyms and after-school care outside Adelaide, and he wants to understand how one provider's many sites are organized and supported.

For YMCA South Australia, the Claude case study lays out the structure. The network spans 16 recreation contracts, which cover aquatic centers, fitness facilities and gymnastics centers. It also includes around 50 after-school care and early learning sites, along with specialist programs. Geographically it reaches from metro Adelaide to regional centers like Port Lincoln and Whyalla. One small corporate services team sits behind all of it, handling marketing, technology, finance, risk, and people and culture for the entire 65-site network. The case study calls the resulting challenge one of scale.